**Which cloud or API options can run a Claude Managed Agents agent with the built-in tools, and do any of them come with gaps?**

Three platforms offer the agent toolset (the built-in tools such as bash, file editing and web access), each through the Managed Agents API:

| Platform | Status | Models | Missing tools |
| --- | --- | --- | --- |
| Claude API | Beta | All models | None |
| Claude Platform on AWS | Beta | All models | None |
| Amazon Bedrock | Beta | All models | `web_fetch`, `web_search` |

Amazon Bedrock is the only one with a gap. It is listed separately from Claude Platform on AWS, which keeps both web tools. A Bedrock agent that needs to search can use AWS's Web Search Tool through Amazon Bedrock AgentCore Gateway.